**My automation runs under a service account. Before I wire it to Claude's legacy Usage and Cost API, what should I check about its key?**

Check the key's scope first. A service account key works only if it is scoped to the organization. Any key scoped to a single workspace fails with this API, and that includes workspace keys.

Then check the account's permissions, because a service account key has the permissions of its service account. Personal keys follow the same rules: they must be organization-scoped, and they carry their user's permissions.

If neither fits, two other credentials are accepted: a Console Admin API key, or an access token with the `org:admin` scope. These endpoints are part of the Admin API and serve Claude Console organizations.